Every 403 in Hana's deployment tool shows the same canned message, "forbidden", and colleagues who upload plugin updates through it keep asking her what went wrong.

The tool sends files to Create Plugin Version, `POST /v1/organizations/plugins/{plugin_id}/versions`, part of Anthropic's Plugins API. That endpoint has one specific code paired with HTTP status 403: `sandbox_egress_restricted`. The code is found in the response body at `error.details.error_code`. Hana can read that field whenever a 403 arrives and display the code when it is present, so her colleagues see `sandbox_egress_restricted` by name. General HTTP errors remain possible on this method, so the tool still needs a default message.

The Plugins API works for Claude Enterprise organizations only. Claude Platform (Claude Console) organizations and organizations with HIPAA readiness enabled don't have it.